A failed run, in a scheduled read of Security posture activities from the Compliance API Activity Feed, is one where a request still fails after the Compliance API error-handling retries. End the run at that point, since the following run reads its whole 4-hour window again. When runs keep failing or stay stopped for longer than 4 hours, the activities they missed are read by the next daily re-read, which looks back 15 days.